The `@anthropic-ai/sdk/helpers/json-schema` import path in the Claude TypeScript SDK provides `jsonSchemaOutputFormat()`. Wrap a plain JSON schema in this function and give the result to `client.messages.parse()` as `output_config.format`. That turns on structured outputs, the feature that makes Claude's response follow a schema sent with the request, and the API answers with a response that conforms to it. Zod does not need to be installed.

```typescript
import { jsonSchemaOutputFormat } from "@anthropic-ai/sdk/helpers/json-schema";

const client = new Anthropic();

const response = await client.messages.parse({
  model: "claude-opus-5-6",
  max_tokens: 1024,
  messages: [{ role: "user", content: "Extract the order: two desk lamps." }],
  output_config: {
    format: jsonSchemaOutputFormat({
      type: "object",
      properties: { item: { type: "string" } },
      required: ["item"],
      additionalProperties: false
    } as const)
  }
});
```